**Q: We put text typed by our users into JSON bodies that we send through `ant` on stdin. Is there anything special to escape beyond normal JSON quoting?**

Yes: a leading `@`. Anthropic's `ant` CLI for the Claude API supports `@file` references, where a string in a stdin body that begins with `@` is swapped for the contents of the file it names. If text you don't control starts with `@` followed by a path, `ant` sends that local file in the request in place of the text.

Escape the first character of any such string. In JSON, write it as `\\@`:

```json
{"system": "\\@./notes.txt"}
```

With that escape the string is treated as literal text. Apply it whenever a body can contain content from someone else.